An engineer on a piano-practice coaching app suspects that edited chat history is costing Claude Sonnet 5.5 its earlier reasoning, but she doesn't know which names to look for in requests and logs.

She needs the preserved-thinking prefix check on the Claude API, which compares a replayed conversation with the one recorded in each `thinking` block's `signature`. Two names belong to it: `prefix_mismatch_behavior` and `input_transformations`. For a mismatch, the choices are `"error"`, which fails the request, and `"drop_block"`, which drops the reasoning after the edit point and keeps serving. She logs `input_transformations` or the 400s either way.

Anthropic's Prefix checks page gives the result model by model. Defaults differ by model and by surface, and an unset field can mean the check is recorded but not applied, so she sets the value explicitly under the opt-in header.